**Q: I'm building a coding agent on the Claude API that reports "step 3 of 10" on each call. It feels sloppy to leave "step 2 of 10" sitting in the history. What's the right pattern with prompt caching on?**

Leave it there. The cache-safe pattern has two parts. First, append the current line ("step 3 of 10") to the end of the newest user turn, after the last cache breakpoint. Second, on later requests resend every earlier turn exactly as you first sent it, outdated status line included.

Claude's prompt cache matches the request prefix byte for byte, so deleting or refreshing "step 2 of 10" in an old turn invalidates everything that follows it, and that part is billed as a cache write rather than a read.